**Where token numbers come from in a Claude API call from C#: a timeline**

Anthropic's C# SDK deals with input tokens at three moments in the life of a request.

**Ahead of the call: measure.** `client.Messages.CountTokens` reports the size of an input. Its argument is a `MessageCountTokensParams` with `Model` and `Messages`, its result is a `MessageTokensCount`, and the figure is the `long` property `InputTokens`.

```csharp
MessageTokensCount result = await client.Messages.CountTokens(new MessageCountTokensParams {
    Model = "claude-opus-5-6",
    Messages = [new UserMessageParam { Content = "Which trains run tonight?" }],
});
long inputSize = result.InputTokens;
```

A request that includes tools needs extra care at this step. The counting class types its `Tools` property with the union `MessageCountTokensTool`, whereas `MessageCreateParams` uses `ToolUnion`. When the mismatch affects the code, the compiler says so.

**While building the call: mark what to cache.** Prompt caching reuses repeated input across requests and is requested through a `CacheControl` property. That property is found on text blocks such as a system prompt's `TextBlockParam`, on tool definitions as `Tool.CacheControl`, and on the request itself as `MessageCreateParams.CacheControl`. On a text block the value is written `new CacheControlEphemeral()`, and the class sets `Type` to `"ephemeral"` without help. A time to live is optional: `Ttl` takes `Ttl.Ttl5m` or `Ttl.Ttl1h`, as in `new() { Ttl = Ttl.Ttl1h }`.

**Once the reply arrives: verify.** Cache hits are checked on the response. Read `response.Usage.CacheReadInputTokens` and `response.Usage.CacheCreationInputTokens` to see how many input tokens were served from the cache and how many were written to it.